A fund accountant is asked three things in one week: how purchases built up what the fund paid for its tokens, which batches are currently up or down in value, and how that acquisition cost moved over the quarter.

The tres-report-advisor skill, from the TRES Finance plugin for Claude Code, names one cost basis report for each need. Cost Basis Inventory (`COST_BASIS_INVENTORY`) shows how acquisitions build the cost basis stack. Cost Basis Stack Per Wallet (`COST_BASIS_STACK_PER_ACCOUNT`) lists individual tax lots with their unrealized gains. Cost Basis Roll Forward (`COST_BASIS_ROLL_FORWARD`) shows the movement of cost basis from opening to closing.

The name in parentheses is the API type for generating each report programmatically. For the per-wallet report, the display name says "Wallet" while the API type says `ACCOUNT`.